**claude.ai and the web Console for experimenting with Claude**

claude.ai and Anthropic's web Console were the two places where users could experiment with Claude, according to a reference answer in the evaluation set of the Claude Cookbook guide "Retrieval augmented generation" (July 2, 2024). In that guide's recorded evaluation, a generated answer that named the API Quickstart and Workbench instead missed both and was graded incorrect.